**`authorization_token` on a `github_repository` resource**

`authorization_token` carries the GitHub token for a `github_repository` resource, the resource that clones a repository into a Claude Managed Agents session (beta `managed-agents-2026-04-01`) on an Anthropic-hosted `anthropic_cloud` environment. For a public repository such as `anthropics/claude-cookbooks`, a fine-grained personal access token with public-repo read access is sufficient. This Python example reads the token from an environment variable:

```python
import os

GH_TOKEN = os.environ.get("GITHUB_TOKEN")
resource = {
    "type": "github_repository",
    "url": "https://github.com/anthropics/claude-cookbooks",
    "authorization_token": GH_TOKEN,
    "checkout": {"type": "branch", "name": "main"},
}
```